**"No commentary between tool calls" is an experiment**

"No commentary between tool calls" is an instruction that tells a Claude API agent to skip the text it would write between one tool call and the next. It removes output tokens, which reduces time to finish. It is a candidate to test and isn't a safe default. The instruction fits only where nobody reads that text, and it can cost quality, since commentary can help keep the model on track on long tasks. Run the eval with and without it before adopting it.